A furniture retailer runs a support chatbot on the Claude API. Every customer message goes out with the same long system prompt of return policies and assembly guides, so the team pays to process identical text again and again, and replies start slowly.

Prompt caching is built for this pattern. It reuses parts of a prompt that were already processed, such as a large system prompt, a document or conversation history, across API calls. The API reads that content from cache at a fraction of the standard input price, which lowers both cost and latency.

Billing has two parts. A cache write is charged when the policy text is first stored. A cache read, also called a hit, is charged when a later request retrieves it. Both are priced relative to the model's base input price, and the read multiplier differs by model.